**`autoUpdaterIdleRestartHours`, `liveArtifactsEnabled` and `projectCoordinatorEnabled` in Claude Desktop**

The Claude Desktop v18.57950.1 release entry (2026-12-08), which also covers 18.57950.0, added these three MDM keys. `autoUpdaterIdleRestartHours` is an integer for the auto-update hold while Claude is in front. `liveArtifactsEnabled` is a boolean that allows Live Artifacts. `projectCoordinatorEnabled` is a boolean for the project coordinator; it was new in 18.57950.1 and was not in 18.57950.0. For non-MDM users or Bootstrap, the JSON looks like this, with type placeholders:

```json
{
  "autoUpdate": { "idleRestartHours": "<integer>" },
  "artifacts": { "liveEnabled": "<boolean>" },
  "workspace": { "projectCoordinatorEnabled": "<boolean>" }
}
```